`ANTHROPIC_BEDROCK_REGION` points Anthropic's `ant` CLI at Amazon Bedrock's `bedrock-runtime` endpoint, and adding `AWS_BEARER_TOKEN_BEDROCK` makes it authenticate with a bearer token rather than the default AWS credential chain:

```bash
AWS_BEARER_TOKEN_BEDROCK="your-bearer-token" \
  ANTHROPIC_BEDROCK_REGION=us-west-2 \
  ant messages create \
    --model us.anthropic.claude-opus-5-6 \
    --max-tokens 1024 \
    --message '{role: user, content: "Hello!"}'
```

Several settings outrank the region and can send the request elsewhere, so leave them unset: `ANTHROPIC_API_KEY`, `ANTHROPIC_AUTH_TOKEN`, an `ant` profile, Workload Identity Federation variables and settings for other cloud platforms. Claude Opus 5.6 is a Covered Model, whose data retention requirement must be met before you call it.